`structured_content` is an attribute of the result that `call_tool` returns in the Python MCP SDK (2.4.0 or higher). It holds data that the application can use directly. The client in the 2026-07-28 Model Context Protocol (MCP) client tutorial demonstrates this by checking whether the value is a list and, if so, adding a line to its output that says how many items the tool returned.

```python
# structured_content is data the application can use directly.
if isinstance(result.structured_content, list):
    final_text.append(f"[{tool_use.name} returned {len(result.structured_content)} items]")
```